# Incident review: a 400 error after switching to Claude Opus 5.6

**Summary.** A team changed the model of its ticketing bot to `claude-opus-5-6`, and requests that used the Messages API's MCP connector (beta), which links Claude to remote Model Context Protocol servers, failed with a 400 response and the error code `mcp_server_name_invalid`.

**Cause.** The server's `url` was a valid public `https://` address, but its `name` was still a label left over from development:

```json
{
  "type": "url",
  "url": "https://example-server.modelcontextprotocol.io/sse",
  "name": "localhost:8080"
}
```

On Claude Opus 5.6 and Claude Sonnet 5.6, the API checks server names. It refuses a name that is empty, too long, or holds an unsupported character, and the colon is one such character. The error message states the limits.

**First repair attempt.** An engineer renamed the server to `example-mcp` in `mcp_servers` only. That broke a second rule: the `mcp_server_name` of each `mcp_toolset` entry in `tools` must match a server defined in `mcp_servers`, and each defined server must be referenced by exactly one toolset. Both places needed the new name:

```json
{ "type": "mcp_toolset", "mcp_server_name": "example-mcp" }
```

**Stored conversations.** The name check on these two models also covers `mcp_tool_use` blocks, which record Claude's MCP tool calls, when an application sends them back. Saved history still carried `localhost:8080` in `server_name`. For those running conversations the team followed the renaming steps in the Claude Opus 5.6 migration guide; Claude Sonnet 5.6 has its own guide.

**Action item.** New server names are short and use only ASCII letters, digits, hyphens and underscores.